# Toolset, MCP and custom tool calls compared (Managed Agents, C#)

Three event types announce a tool call in a Claude Managed Agents stream (beta, under `client.Beta` in the C# SDK). Each stream item `e` carries the permission that was evaluated for the call, read as `e.EvaluatedPermission?.Raw()`. The client's duty depends on both the event type and that value.

| Event type | `"ask"` | `"allow"` | `"deny"` |
|---|---|---|---|
| `BetaManagedAgentsAgentToolUseEvent` | confirm | no answer | no answer |
| `BetaManagedAgentsAgentMcpToolUseEvent` | confirm | no answer | no answer |
| `BetaManagedAgentsAgentCustomToolUseEvent` | confirm, run later | run now | no answer |

A confirmation looks the same for all three:

```csharp
new BetaManagedAgentsUserToolConfirmationEventParams { ToolUseID = id, Result = allowed ? "allow" : "deny" }
```

A person or your own rule supplies `allowed`. If nobody is watching the run, deny, and never wave through every paused call. An MCP call can be presented to that decision as `$"{call.McpServerName}/{call.Name}"` along with `call.Input`.

Custom tools differ because your client executes them. With `"allow"` it runs the tool straight away. With `"deny"` it stays silent, since the server answers denied calls. With `"ask"`, approving and running are separate steps: save the approved call under `call.ID`, send the confirmation, and wait for the server to echo it as a `BetaManagedAgentsUserToolConfirmationEvent`. Find the saved call by `echo.ToolUseID`, and execute it only when `echo.ProcessedAt != null` and `echo.Result == "allow"`. A confirmation that is merely queued may still be dropped.

A custom call whose permission is none of the three values in the table must not run. Stop with an error such as `InvalidOperationException`.